**Q: Where does the memo end up after I run `/infringement-triage` in the ip-legal plugin from Anthropic's claude-for-legal repository?**

The location depends on whether you are working inside a matter. When matter workspaces are enabled and a matter is active, the skill tells Claude to write the triage memo into that matter's outputs folder:

```
~/.claude/plugins/config/claude-for-legal/ip-legal/matters/<matter-slug>/outputs/infringe-<mode>-<subject-slug>-YYYY-MM-DD.md
```

In any other case, the memo goes to the plugin's general outputs folder, and Claude is told to surface the path so that you can find the file:

```
~/.claude/plugins/config/claude-for-legal/ip-legal/outputs/infringe-<mode>-<subject-slug>-YYYY-MM-DD.md
```

The file name pattern is the same in both places. It begins with `infringe-`, followed by the mode, a slug for the subject, and the date. The ip-legal plugin is also called the IP Counsel plugin.